`SLACK_BOT_TOKEN` holds the single, static Bot User OAuth Token (prefix `xoxb-`) that the Slack × Claude Managed Agents quickstart bridge in anthropics/claude-quickstarts uses for `chat.postMessage`. For a distributed Slack app, meaning one that serves multiple workspaces, the quickstart's `skill.md` names two changes. The first is to swap the static token for a per-team store keyed on the session's `metadata.slack_team`. The second is to add the Slack OAuth flow. The key is already available, since the bridge sets it at kickoff:

```
metadata: {slack_channel, slack_thread_ts, slack_team}
```